The session tool runner for Claude Managed Agents (`client.beta.sessions.events.toolRunner` in the TypeScript SDK) runs allowed custom tool calls, but it neither sends tool confirmations nor shows the agent's messages. It runs beside an event loop that you write. Your loop sends the `user.message`, answers `ask` for `agent.custom_tool_use` events too, and leaves execution to the runner.

```typescript
case "agent.tool_use":
case "agent.mcp_tool_use":
case "agent.custom_tool_use":
  if (event.evaluated_permission === "ask") {
    await client.beta.sessions.events.send(session.id, {
      events: [{
        type: "user.tool_confirmation",
        tool_use_id: event.id,
        result: (await approve(event)) ? "allow" : "deny", // you write approve()
      }],
    });
  }
  break;
```